**When sending a file to a connector isn't available**

A custom `ANTHROPIC_BASE_URL` value, Code Mode turned on, feature-flag fetching turned off, or a Claude Code version older than v2.1.333 each rules out sending files from your computer to a claude.ai connector. So does any session other than an interactive local one started in VS Code or the terminal. These are requirements of Claude Code's file transfers feature, which is in beta.